**Decision guide: which reference book and pathway for a drug or biologic?**

For drugs and biologics, Anthropic's clinical-trial-protocol skill (in the anthropics/healthcare repository's healthcare plugin) holds that the regulatory pathway determines everything. Its research step therefore has Claude choose a pathway and identify the matching reference product.

- **Is it a generic of an approved drug?** The pathway is ANDA, and the reference drug is identified in the Orange Book.
- **Is it a modified approved product, with a new dose, route, indication or formulation?** The pathway is 505(b)(2), and the Orange Book again identifies the reference drug.
- **Is it a new chemical entity (NCE)?** The pathway is NDA. The skill notes that NCE status affects both exclusivity and data requirements.
- **Is it a biologic?** The pathway is BLA, and the reference is identified in the Purple Book.

Both books are called essential in the skill's notes.

Two rules hold whichever branch applies. According to the skill, an investigational new drug application (IND) is required for all drugs and biologics, and the NSR (nonsignificant risk) exemption known from device studies has no equivalent. ICH guidelines are also mandatory for protocol design.

The research is then measured against the drug and biologic checklist. It asks whether the product is classified (OTC or Rx, controlled schedule, NCE status), the pathway is set, CFR references are documented and the reference drug is identified. It also covers the pathway's clinical data requirements, IND requirements and clinical hold risks, ICH E6 (GCP), E9 (statistics) and E10 (control group), pediatric and geriatric needs, and manufacturing/CMC considerations for biologics.

The skill's output is preliminary and is not regulatory advice.